**Decision guide: three ways to get cost answers from Pelanor**

Pelanor's FinOps platform uses Claude to explain cloud spending. Anthropic's case study of the company describes three capabilities, and each fits a different situation.

**If you have a specific question, ask it in conversation.** Suppose database costs jumped on a particular day. On Pelanor's platform, Claude can follow the increase through specific microservices, identify the code changes that set it off and find the engineer responsible. Follow-up questions continue from there.

**If you have not noticed a problem yet, automatic monitoring applies.** Claude watches for cost anomalies on the platform and writes detailed explanations without being asked. When costs spike, the customer receives a report covering what happened, why, and who to contact, which the case study says makes manual root cause analysis unnecessary.

**If you want to watch for a condition of your own, describe it to Agent Composer.** This feature, which the case study said would launch in August, takes a monitoring goal written in plain English and has Claude create the complete automation. Sample goals include "watch for new service adoption across engineering teams" and "alert me if any customer's costs exceed 30% of revenue."

**What each role gets from conversations with Claude, according to the case study**
- Finance teams attribute costs to specific business outcomes.
- Engineers see the real cost impact of their code.
- Executives make informed decisions about infrastructure investments.